# Review notes: two server entries in a plugin's `.mcp.json` for Claude Desktop on 3P

The change under review adds two remote MCP servers to a plugin for Claude Desktop on 3P (third-party). The first entry, `build-api`, sets `headersHelper` so that a script supplies its token. The second, `wiki`, uses OAuth and sets `oauth.clientId`.

**On `build-api`: move `headersHelper` out of the plugin.** For a server that takes its token from a script, this field belongs on an administrator's `managedMcpServers` entry rather than in the plugin's `.mcp.json`. An entry that uses `headersHelper` or a placeholder is what lies behind the message "This connector is provided by a plugin, and you can't sign in to it here." Versions before Claude Desktop 19.28495.1 word it with "cannot". If Claude can't use the server, the remedy is to replace it with a managed MCP server.

To do that, ask the administrator for a `managedMcpServers` entry with a `transport`, the plugin server's `url`, and `headersHelper`. The other authentication choice for such an entry is `oauth`. Claude Desktop uses the managed entry in place of the plugin server when either the `url` or the name is the same.

**On `wiki`: remove `oauth.clientId`.** A sign-in outside **Code** requires that the field be left out. Its absence is one of the checks for "Claude can't sign you in to `<server-name>` through this plugin." If that message appears after the fix, confirm that the entry is valid, that `disableDeepLinkRegistration` isn't `true`, and that `claude://` links open Claude Desktop.